**An ordinary-looking path that lands somewhere protected**

Gareth, a build engineer, leaves Claude Code running in auto mode, where a classifier reviews actions instead of him. He returns to find it waiting for approval to write under `tools/conf/`, a path that looks routine. That directory is a symlink, and the write resolves to one of Claude Code's protected paths, locations whose writes have a defined outcome in each permission mode.

Claude Code goes by the real destination. When a write passes through a symlink and resolves to a protected path that the requested path doesn't name, it gets the protected-path outcome for the current mode, with one exception: where that outcome routes the write to the classifier, this write prompts the user instead.

This covers writes through a symlinked directory and writes by Bash or PowerShell commands. Gareth should check where the link leads, then approve or decline.